When an app built on the TypeScript Claude Agent SDK wants markup it can render as a mockup for Claude's clarifying questions, it can have previews delivered as styled `<div>` fragments, such as `<div style="padding:12px;border:1px solid #ddd;border-radius:8px">…</div>`. Each fragment sits in the `preview` field of an `AskUserQuestion` option. Three things are rejected by the SDK ahead of the `canUseTool` callback: `<script>`, `<style>` and `<!DOCTYPE>`. This format comes from giving `toolConfig.askUserQuestion.previewFormat` the value `"html"`.

```typescript
toolConfig: { askUserQuestion: { previewFormat: "html" } }
```